**I found an old C# snippet with `BudgetTokens` in it. What are the rules for that number, and can I still use it with Claude?**

The snippet uses a thinking budget, which the Anthropic C# SDK writes as `new ThinkingConfigEnabled { BudgetTokens = N }`. It is the thinking mode for older Claude models. `N` must be at least 1024 and below `MaxTokens`, so 4000 is valid alongside `MaxTokens = 16000`, while 16000 is not.

Whether you can send it depends on the model. It is deprecated on Opus 4.6 and Sonnet 4.6. It is removed on Fable / Mythos 5/5.1/5.2, Opus 4.7+ and Sonnet 5+, where sending it returns a 400. For all of these newer models, replace it with `ThinkingConfigAdaptive`, which lets Claude decide when and how much to think.